`client.Post` sends a request to a path you name, which lets the Anthropic Go SDK reach undocumented endpoints despite being typed for the documented Claude API. `client.Get` and methods for other HTTP verbs serve the same purpose. Any `RequestOptions` configured on the client, retries among them, still take effect on these calls.

```go
var params map[string]any
var result *http.Response
err := client.Post(context.Background(), "/unspecified", params, &result)
if err != nil {
	panic(err)
}
```